File expiry in the Claude Files API, set in the Anthropic PHP SDK with `expiresInSeconds` (0.43.0 or later, no beta header), determines when a file expires, and messages that reference it afterwards fail. It is not a guaranteed-deletion control. Before relying on it for data handling, read File expiration at `https://platform.claude.com/docs/en/build-with-claude/files.md` rather than assuming that an expired file has been deleted.